Halfway through a tutorial on helping Claude pick from many tools, a bootcamp instructor, Kwame, wants a number his class can check on their own screens to confirm nothing went wrong. The Claude Cookbook's Python recipe "Tool search with embeddings" supplies one. After its 8-tool demo library is encoded with SentenceTransformer's `all-MiniLM-L6-v2` model into the NumPy array `tool_embeddings`, the recipe prints the array's shape:

```python
print(f"✓ Created embeddings with shape: {tool_embeddings.shape}")
print(f" - {tool_embeddings.shape[0]} tools")
print(f" - {tool_embeddings.shape[1]} dimensions per embedding")
```

The shape is `(8, 384)`. An embedding is a vector that captures the meaning of a text, and the array holds one row per tool, so the 8 counts the four weather and four finance tools. The 384 is the number of dimensions this model produces per embedding. Kwame tells students to expect both figures with the unmodified library.